A shared doc artifact in Claude shows its collaborators to one another. Every person who has been added to the doc can see who else is active, and can also see the comments and changes that others make. An artifact here is a doc that Claude created from a chat and that the user then shared with teammates in their organization.